`chat-privilege-change` is a chat event in the Zoom Video SDK for Web that fires when the chat privilege changes. Its payload has one field, `chatPrivilege`, whose type is `ChatPrivilege`. The event appears among the chat events in the events reference of the Zoom plugin, a partner-built Claude plugin in the anthropics/knowledge-work-plugins repository, with this signature:

```typescript
client.on('chat-privilege-change', (payload: {
  chatPrivilege: ChatPrivilege;
}) => {});
```